Board, projector, paper and the lesson's own pages make up the starting kit. Extras such as cards, mats or a template are added only if the activity truly depends on them, since the worksheet can usually carry the same thinking work. A printable that qualifies is delivered along with the other lesson documents, in the form that serves it best, whereas equipment already owned by the classroom just gets listed. This light-materials rule belongs to `k12-lesson-plan-creation`, the lesson-planning skill for Claude for Teachers.